No fact may be invented when the Clinical Trial Forecast skill condenses one trial's findings, and citations must stay exactly as they appear in the input files. Those inputs are the per-item JSON answers for the trial and the trial's registry summary, and the content has to come from them. Both rules, the ban on added facts and the requirement to leave citations unchanged, are given to Claude by the `trial_checklist_condense` prompt in the anthropics/life-sciences repository.